Release engineer Sofia mirrors every container image into her company's internal registry and wants each deployment tied to exact image content, not just a tag. Her first idea was to edit rendered manifests with a search-and-replace script.

The cma-sandboxes Helm chart, from the Kubernetes recipe in the anthropics/anthropic-cli repository, has values for both needs. By default its two images come from `us-docker.pkg.dev/anthropic-public-registry/sandboxes`, at the chart's own version. Setting `image.registry` and `image.tag` changes where they come from and which tag is used. Setting `image.dispatcherDigest` and `image.sandboxDigest` pins them by digest, an identifier for exact image content.

```yaml
image:
  registry: <internal registry>
  tag: <tag>
  dispatcherDigest: <digest>
  sandboxDigest: <digest>
```

A team with no mirror can leave `image.registry` and `image.tag` alone and keep the public registry and the chart's version.